The instrument-data-to-allotrope skill in Anthropic's Bio-Research plugin lists two native allotropy parsers for flow cytometry and two for solution analysis. Under flow cytometry, BD Biosciences FACSDiva has the Vendor enum value `BD_BIOSCIENCES_FACSDIVA` and reads .xml, and FlowJo has `FLOWJO` and reads .wsp. Under solution analysis, Roche Cedex BioHT has `ROCHE_CEDEX_BIOHT` for .xlsx files, and Beckman Coulter Biomek has `BECKMAN_COULTER_BIOMEK` for .csv files.